Python code that constructs `AnthropicBedrockMantle` talks to Amazon Bedrock's `bedrock-mantle` integration, while code built on `AnthropicBedrock` or the Bedrock SDK talks to `bedrock-runtime`. To call Claude Platform on AWS instead, change the installed package from `anthropic[bedrock]` to `anthropic[aws]` and construct the platform's own client. That client is in beta and is called `AnthropicAWS`:

```python
from anthropic import AnthropicAWS

client = AnthropicAWS()
```